The Transports Working Group of the Model Context Protocol (MCP) does not own authorization. Its charter places authorization protocol mechanics, credential and token semantics, application identity and authorization policy out of scope. Authorization mechanics stay with the Auth IG, and broader security requirements stay with the Security IG. The Transports group's role here is limited to coordinating with the relevant groups on how transport bindings carry authorization data that has been agreed.